# Rollout checklist for administrators: Claude Desktop v1.44121.1 in 3P deployments

Before moving a third-party (3P) deployment to Claude Desktop v1.44121.1 (2026-09-02) or past it, check four settings affected by that release.

**1. Does anyone rely on the Usage page cost estimate?** This one was marked as breaking. The estimate now depends on `inferenceModelPricingEnabled`. A configuration that sets only `inferenceModelPricingMultiplier` or `inferenceModelPricing` used to turn the estimate on and no longer does. Those two keys refine the figure only while the enabling key is on.

**2. Are proxy variables set in Claude Code's managed settings?** Look in the `env` block of `managed-settings.json` and of the organization's server-managed Claude Code settings for `HTTPS_PROXY`, `HTTP_PROXY` and `NO_PROXY`. The release made them apply to Chat, Cowork and Code sessions even when a system proxy is configured on the computer, so confirm that the values are current.

**3. Is `isClaudeCodeForDesktopEnabled` set to `false`?** Under that value the app stopped starting Code sessions even on a direct request, Preview stopped scanning projects for a dev server, and the computer stopped being offered for Remote Control. Tell users that "Code sessions are turned off by your organization" replaced the retry prompt.

**4. Should session titles reach the OpenTelemetry export?** A new event, `desktop_session_title_set`, carries the title of each Cowork and Code session together with the Claude Code session ID, which serves as the join key. Two conditions apply separately. The event is sent when `otlpDesktopLogLevel` is `info` or lower, and its title text is included only when `userPrompts` is part of `otlpContentCapture`.